**From a toy demo to reviewing building reports**

Elena, a developer at an engineering firm, has a demo in which Claude calls a fake weather tool. Her next job is a button that automatically reviews structural reports, and she assumes she must design something new.

The agent loop on the Claude API keeps the same shape in production. Her code sends messages with tools, runs any tool Claude requests, feeds the result back, and stops when the stop reason is anything but `tool_use`. That loop can power a compliance agent that reads a structural report, looks up the relevant building codes through a tool, and writes risk findings to the database one by one as it works.

Only the tools and plumbing change. Real tools replace the mock lookup, results stream to the UI as server-sent events, and findings are persisted to a risk-finding table.